**Q: I've supervised clinic students for years. My understanding is that the malpractice rationale behind Anthropic's /client-comms-log skill is largely about protecting the professor. Do I have that right?**

That matches how the skill, found in the legal-clinic plugin of the anthropics/claude-for-legal repository, explains it. Malpractice defense is the first of its four reasons for keeping a client communications log. Its reasoning is that when a client claims "no one ever told me [X]," a dated entry showing otherwise is the answer. The skill then states that clinical professors carry professional liability on student work and that contemporaneous records, meaning records made at the time of the contact, protect them.